Imagine a settings panel that lets users tune sampling with a slider and then passes the chosen number along in each request. If the model behind the panel is Claude Sonnet 5 (model ID `claude-sonnet-5`), those calls come back with a 400 error. On this model, setting `temperature` produces that error, and so does setting `top_p` or `top_k`. The fix is to stop sending these fields when the target is Claude Sonnet 5.